Counting the input tokens of a prompt in Java calls for a different params class than creating a message does. Where `client.messages().create(...)` takes `MessageCreateParams`, the Claude Java SDK's `client.messages().countTokens(...)` takes `MessageCountTokensParams` from `com.anthropic.models.messages`. The example counts a short question for Claude Opus 5.6 and stores the `long` returned by `.inputTokens()`.

```java
MessageCountTokensParams countParams = MessageCountTokensParams.builder()
    .model("claude-opus-5-6")
    .addUserMessage("Which plan includes phone support?")
    .build();
long count = client.messages().countTokens(countParams).inputTokens();
```